**Design Note: The Support Network Around Claude Cowork Users**

**Goal.** Teams adopting Claude Cowork, Anthropic's product for delegating multi-step knowledge work, should have support from day one and training that reflects their own jobs.

**Champions.** The network rests on champions, enthusiastic adopters who spread use among colleagues. Each department or team contributes two or three, chosen within the pilot group. Good candidates are pilot volunteers and people who already experiment with AI tools.

**What champions receive.** Early access comes first, since champions need fluency before everyone else arrives. They also get key talking points covering the differences between Claude Cowork and Chat, the right contact for help, and the way to report issues. A dedicated communication channel lets them share wins, tips and common questions with one another. The organization recognizes and rewards what they contribute.

**Office hours.** Champions give hands-on help at drop-in sessions held weekly or biweekly. Users arrive with real work.

**Department sessions.** Each team gets a customized session with an executive sponsor, focused on workflows that matter to that team. The centerpiece is a real task drawn from the team's actual work, and a demo walkthrough does not substitute for it. Teams are equipped with workflow templates ready to customize, plus the skills and plugins that suit their function. Skills are instruction sets that Claude loads dynamically for specialized tasks, and plugins bundle skills, connectors and subagents together.

**Finding gaps.** Training is packaged into trackable courses in the organization's learning management system (LMS). Completion rates by department show which teams need additional support.